Code that parses a successful artifact analytics response from the Claude API has two things to read: the list of results and a marker for whether more results follow. `GET /v1/organizations/analytics/artifacts`, known as Get Artifact Activity, answers with status 200 and places the activity rows in an array named `data`. The pagination cursor is named `next_page`. Without `group_by[]` in the request, the full breakdown by artifact type and shared status arrives in one response and that cursor is null every time.